Consider a chat product built on the Claude API whose users keep returning to one conversation over a long time, or a task that requires so many follow-up steps and tool calls that it could outgrow the context window. Both cases suit a feature that summarizes older context by itself once a token count is reached. On Claude Platform, that feature is threshold compaction, currently in beta.